**Q: Writing error handling for Claude fast mode requests. What are the distinct reasons I might see a `429`?**

Plan for two causes when sending `speed: "fast"` through the Messages API.

1. **Rate limit exceeded.** Fast mode has a dedicated rate limit, tracked apart from your standard limits. Going over it produces a `429` with a `retry-after` header, which tells you when capacity is available again.
2. **Ramp limit hit.** Fast mode also has ramp limits of its own. When fast mode usage rises sharply, requests can come back with `429` although you haven't reached the rate limit.

The second case is the one that surprises people, since remaining quota doesn't rule out a `429` after a sudden jump in traffic. On Claude Models on Google Cloud (Google managed), Google Cloud is the party that manages rate limits and quotas.